A developer adding Model Context Protocol (MCP) support to a desktop assistant has a working form. The user fills it in, and then nothing happens, because she has not worked out how the answers return to the server that asked.

In MCP protocol version 2026-07-28, a server asks for user input (elicitation) by returning an `InputRequiredResult`. Once the client has gathered the input, it retries the original request with a new JSON-RPC `id`. The retry's `params` carry the answers in `inputResponses` and echo back the exact `requestState` value, if the server included one. After a first call with `id` 1, the retry looks like this (`_meta` omitted):

```json
{
  "jsonrpc": "2.0",
  "id": 2,
  "method": "tools/call",
  "params": {
    "name": "bookVacation",
    "arguments": {
      "outboundFlight": "EX101",
      "returnFlight": "EX102",
      "hotelId": "beachfront-hotel"
    },
    "inputResponses": {
      "bookingConfirmation": {
        "action": "accept",
        "content": { "confirmBooking": true }
      }
    },
    "requestState": "opaque-string-from-the-server"
  }
}
```

Her client copies `requestState` unchanged from the server's result.